**Shortcut for switching permission modes in Claude Code?**

`Shift+Tab`. It cycles through `default` and `acceptEdits`, then `plan`, `bypassPermissions`, and `auto` where those are available. The mode indicator labels `default` as Manual, so look for that word there.

On certain prompts the key does something else. At the plan approval prompt, `Shift+Tab` approves the plan. On a file permission prompt, it closes the comment field if you have one open. If no comment field is open, it selects the option that allows the action for the rest of the session, provided the permission prompt offers that option. Check which prompt is on screen before you press it.